**Getting the review before the next step**

Ingrid wants Claude Code's review helper to report before any more edits happen. Her workaround has been to sit idle in the terminal until the report arrives.

In interactive Claude Code sessions, Claude can wait for a subagent (a delegated assistant that otherwise starts in the background) once fork mode, which is on by default, is off. Ingrid first sets `CLAUDE_CODE_FORK_SUBAGENT` to `0`, for example in `settings.json`:

```json
{
  "env": {
    "CLAUDE_CODE_FORK_SUBAGENT": "0"
  }
}
```

Next she runs `claude` again from her shell. A colleague working in VS Code would open a new conversation instead. Finally, she asks Claude to wait whenever she needs the result first, with a request such as "run the reviewer subagent and wait for its report".